Henrik administers a platform with two agent services, one in TypeScript and one in Python, both with dependencies pinned long ago. Before asking the teams to make their system prompts identical across machines for cache reuse, he needs to know which package versions to require.

The Claude Agent SDK option involved moves per-user context out of the `claude_code` preset, the Claude Code CLI's system prompt, and into the first user message. Each language has its own minimum:

- TypeScript: `excludeDynamicSections: true` requires `@anthropic-ai/claude-agent-sdk` v0.2.98 or later.
- Python: `"exclude_dynamic_sections": True` requires `claude-agent-sdk` v0.1.58 or later.

Henrik checks both pins and raises any that fall below these versions. He also confirms that each service uses the preset object form, since the SDK ignores the option when a custom prompt is passed instead of the preset.